**`["direct", "code_execution_20260120"]`: both callers at once**

`["direct", "code_execution_20260120"]` is the `allowed_callers` value that opens a Claude API tool to two contexts. A model that supports programmatic tool calling, for example `claude-opus-5-6`, may then call the tool directly or from a script in the code execution container. The value is valid, but the recommendation is to pick a single caller per tool, either `["direct"]` or `["code_execution_20260120"]`, because one caller gives the model clearer guidance on how best to use that tool.

```json
"allowed_callers": ["direct", "code_execution_20260120"]
```